Each request that bills a customer under Claude Platform OAuth linked billing (beta) needs error handling for the two `402` billing errors and for the `403` codes. Checking the customer's user profile first doesn't remove that need. Even with an active connection between the customer's Claude organization and your app, billing the customer isn't guaranteed, so don't treat a `connection_status.type` of `connected` as assurance.